**Q: I assumed that any missing document stops the medical necessity review in the anthropics/healthcare Prior Authorization Review skill until the provider sends it. Is that how it works?**

Not for every gap. The Documentation Gap Check in the skill's Intake & Assessment subskill compares the coverage policy's documentation requirements with the clinical data extracted from the request. When it finds gaps, the skill tells Claude to inform the user and list each one with its criticality level and the specific request for the missing item. Claude is also told to note that medical necessity can still be assessed if the gaps are non-critical. That statement is conditional: it covers non-critical gaps only, which is why each gap carries a criticality marker.